A university help-desk technician is asked by a chemistry professor to find "where all my chats and charts actually live" on an old workstation before the machine is reassigned. The professor belongs to two research organizations and can't tell which files go with which.

The Claude Science desktop app, which has now closed because Claude Science moved into Claude, stored member content locally on each member's computer. Its data directory holds conversations, generated artifacts, delegation configurations, and workspace files. These sit in a separate subfolder for each organization, named `orgs/<organization-id>/`, and are kept as a local database plus files. The technician should look in the data directory, which is `~/.claude-science/` (or `%USERPROFILE%\.claude-science\` on Windows) unless a different one was set. The professor can add the work to Claude at claude.ai/move-claude-science.